MAX_CLAIMS is the cap on how many claims the claim-extraction step of the Clinical Trial Forecast skill may return from a forecast report. The prompt does not fix its value. The number comes from the brief given to the claims step. The prompt's wording is "Up to MAX_CLAIMS claims, most decision-relevant first," so it sets the order of the list as well as its length. The skill is in Anthropic's anthropics/life-sciences repository.